The Claude Tag API, a beta for managing Claude Tag's Slack settings from code, is accessed with an Admin API key. In a Claude Enterprise organization, the Primary Owner creates that key in claude.ai and gives it one of these scopes:

```
read:claude_tag
write:claude_tag
```